When Anthropic's MCP tunnel Helm chart is installed as release `mcp-tunnel` in namespace `mcp-tunnel`, setup runs as the ServiceAccount `mcp-tunnel-setup`. Letting that identity call the Tunnels API takes a Workload Identity Federation rule, made once the cluster's OIDC issuer is registered. Give the rule the scope `workspace:manage_tunnels`, the audience `api.anthropic.com`, and the subject `system:serviceaccount:mcp-tunnel:mcp-tunnel-setup`. MCP tunnels on Claude Platform are in research preview.